**Decision guide: choosing and describing a humanitarian AI project**

These questions follow the views of Kristy Crabtree, Global Lead of Technology for Programs at the International Rescue Committee (IRC), who spoke with Anthropic about a Burkina Faso pilot that used Claude to build offline health-data dashboards.

**Is the organization waiting for the ideal first project?** Crabtree's position is that no perfect starting place exists.

**Will it be clear whether the project works?** She advised starting with something easy to measure, or with something where it is easy to tell whether it is working well or not.

**Is the candidate mainly attractive because it is shiny?** Her suggestion was to think past "the immediately shiny thing" and consider whatever is annoying and painful for staff. Handling that task allows staff to do more of what they want to do.

**Does the project bear on the ability to change course?** Crabtree explained that data agility is crucial in humanitarian work because getting a program funded takes a lot of advance planning. If the IRC proposes a mobile outreach program, it runs one even when circumstances shift. Should an unforeseen flood or drought make a community-based service model more effective, pivoting can be difficult.

**How will the result be reported?** Crabtree would have the sector replace "AI did this thing" with "health outcomes changed in this way, and AI was a part of that." She applied this to Burkina Faso, where she said the visualizations made for better health outcomes. The IRC's prevention and response work on sexually transmitted infections (STIs) succeeded, she said, and the reason the IRC knew so was that it had better visualizations.